**Can a second Claude check the first one's work after the fact?**

*Our Claude Managed Agents sessions run for ages. I'd love something that tells me if an agent did more than we allowed. Does the checker have to sit inside the session?*

No, it runs apart from the sessions it reviews. The pattern is an offline review job: an optional job that you run yourself and that reads each session's events after they have been written. Because long sessions produce more events than a person can read, the job has Claude read them, and the review flags behavior that goes beyond what you granted the agent.

When you want to see for yourself what an agent did in a session, open the session viewer in the Claude Console. Managed Agents is a beta feature.